**Q: How does a repo tell the Claude apps gateway which team to log my Claude Code spend under? Can I type any friendly name?**

Use the `attributionProject` setting, which you can set at any Claude Code settings level, but the name isn't free-form. Spell the group exactly as your identity provider (IdP) sends it, letter case included. If Microsoft Entra ID sends group Object IDs, set the group's Object ID. This `.claude/settings.json` in a repository names the `payments` group:

```json
{
  "attributionProject": "payments"
}
```

A repository file applies once you trust the folder. The gateway must have `billing_group_tag` set in the `admin:` block of `gateway.yaml`, and both your machine and each gateway replica need Claude Code v2.1.327 or later.